Transcripts of sessions on users' own machines, called local sessions, start being captured for a Claude Enterprise organization through the same step that starts activity recording. That step is enabling the Compliance API. The transcript capture part is tied to Claude Enterprise organizations, whereas the start of activity recording is what enablement does in general.